**All Claude Code hooks are deterministic since the harness runs them, so I can enforce our hard rule with a `prompt` hook, correct?**

Not with that type. Hooks run at fixed points in Claude's loop, but a `prompt` hook or an `agent` hook hands the decision to another model. The outcome is still a model's judgment call, so it isn't deterministic.

For a rule that must hold, pick one of the three types that don't defer to a model's decision:

- `command`, which runs a shell command
- `http`, which POSTs to an endpoint
- `mcp_tool`, which calls a tool on one of your MCP servers

On events such as `PreToolUse`, also add `onFailure: "block"` to that hook so the action is stopped if the hook crashes or times out.